**My reviewers can read Safety Cases. What do they need to upload a response?**

Amazon S3, Enterprise Frontier Safeguards. I figured `s3:PutObject` alone would cover it.

**Answer:** You need one S3 action and one KMS action. In an EFS (beta) customer-owned bucket, your team's responses live under `review-responses/`. On top of the read permissions that your reviewers already hold, add these to their IAM policies:

- `s3:PutObject` on `review-responses/*`
- `kms:GenerateDataKey` on the bucket's key

Check how your upload tool handles encryption too. Responses should be written with the bucket's default encryption, because Anthropic can't read a response that is encrypted under another KMS key.